**From a tagged ticket to a finished PowerPoint**

PowerPoints and research documents at one media agency can begin as tickets on a Kanban-style Notion board. The handoff is a tag: once a Notion agent decides a task is complex enough, it labels it "Claude," and a managed agent takes over, using the company's skills library plus connectors to Slack, Google Calendar and other platforms. The agency even had this agent help manage its own Claude Cowork rollout, among other internal projects. Anthropic's case study names the agent Get Stuff Done and the agency Brainlabs.